A CAD-assistant vendor on Amazon Bedrock sketches a per-client toggle: flip it for each engineering firm that Anthropic accepts, leave it off for the rest, all inside one AWS account. The firms are end customers who apply directly to Anthropic for zero data retention (ZDR) on Covered Models, and Anthropic's approval determines which of them can use it.

The sketch assumes a granularity that may not exist. On Amazon Bedrock, Claude Models on Google Cloud (Google managed), and Microsoft Foundry, ZDR can cover an entire account, project, or subscription. Turning it on for a shared AWS account could therefore extend it to firms that aren't approved. Before designing the routing, the vendor should ask its Anthropic account team how to send approved traffic, and it should make contact before accepting the Platform Zero Data Retention terms.